A pilot program for a screenplay-coverage service has ended, and the developer must stop charging usage to three production companies. The question is how to disconnect them and who will hear about it.

Linked billing, the beta Claude Platform feature that bills an app's usage to a customer's Claude organization, gives the developer two deliberate ways to end one customer's connection. The app's back end can end it through the API, and Anthropic then emails the customer's Admin and Billing members. Alternatively, an Admin of the developer's organization can unlink the customer in the Console, which sends the customer no email.

Choosing the API route doesn't settle the notification. Anthropic doesn't guarantee that an email is sent or delivered, so the service should tell each production company itself, whichever route it takes.